Until now, a drone-inspection planner offered Claude a single function, so the code parsed every request as a weather lookup without asking which function was wanted. A battery-status class is about to be added, and the developer needs a way to route requests.

In the Anthropic Java SDK, each tool call from Claude carries a tool name, and `toolUseBlock.name()` on the beta `BetaToolUseBlock` returns it. By default the name is the class's simple name in snake case, so the class `GetWeather` arrives as `get_weather`. The router tests that string before parsing:

```java
private static Object callTool(BetaToolUseBlock toolUseBlock) {
    if (!"get_weather".equals(toolUseBlock.name())) {
        throw new IllegalArgumentException("Unknown tool: " + toolUseBlock.name());
    }

    GetWeather tool = toolUseBlock.input(GetWeather.class);
    return tool != null ? tool.execute() : new Weather("unknown");
}
```

`GetWeather` and `Weather` are the app's own classes. The battery tool needs a further branch for its name. A class annotated with `@JsonTypeName` uses that value instead.